**Q: Am I right that the token estimates in the single-agent-loop-kit support-desk runbook don't cover everything I'll use in the session?**

You are right. In the support-desk runbook of anthropics/single-agent-loop-kit, the estimates count tokens for the eval runs only. They leave out Claude Code's own usage while it reads and edits.

The estimates also stay in tokens. They are not turned into money, since prices differ by model. This applies to the estimate Claude Code presents at its check-in before the paid run, where it asks whether it is okay to spend that amount: the figure you approve there is a token count for the eval run and excludes Claude Code's own work.